`MIGRATION.md` is a file in the repository of `anthropic`, the Python SDK for the Claude API. It holds the authoritative change list for the upgrade from 0.x to 1.x. If other upgrade guidance disagrees with it about what changed between the two versions, `MIGRATION.md` is the one to follow.